Drafting release notes from a week of finished team work is one job that a user might hand to Claude. Others are turning a bug report into a story in the ongoing sprint, condensing the discussion on a story into a summary, listing one's own open bugs, and checking what remains in the sprint. These five requests are the examples suggested on the Claude marketplace page for the Shortcut plugin.